**Q: I want to script our permission setup in TypeScript. How do I create a new role for my organization with Anthropic's SDK?**

You can't create one from the RBAC roles resource. In the Anthropic TypeScript SDK, RBAC (role-based access control) roles live under `client.organization.rbacRoles`, and the SDK lists no create, update or delete methods for them. The two role methods both read:

```ts
// GET /v1/organizations/rbac_roles/{rbac_role_id} -> RBACRole
const role = await client.organization.rbacRoles.retrieve(rbacRoleID);

// GET /v1/organizations/rbac_roles -> RBACRolesPageCursor
const roles = await client.organization.rbacRoles.list({ ...params });
```

Here `client` is your SDK client. `retrieve` takes only the role's ID and returns one `RBACRole`. `list` takes a params object and returns an `RBACRolesPageCursor`. A script can therefore look up the roles that exist, but these methods won't add, edit or remove one.